**`mcp__memory__.*` and the required `.*` suffix (Claude Code hooks)**

`mcp__memory__.*` is a hook matcher that covers all tools from the MCP server named `memory`, and `mcp__brave-search__.*` does the same for a server with a hyphen in its name. The trailing `.*` cannot be dropped. Without it, `mcp__memory` or `mcp__brave-search` consists only of exact-match characters, so Claude Code compares it as an exact string and no tool matches.

```json
{ "matcher": "mcp__brave-search__.*" }
```